# Questions about launch and resume failures in the TypeScript Agent SDK

These answers cover `startup_failure_reason`, which Claude Code sets when it refuses to start (Agent SDK v0.3.274 or later). All values are reported as results once `CLAUDE_CODE_STARTUP_FAILURE_RESULTS` is `1` in `env`.

**I start Claude Code from a wrapper script and get `initialize_not_first`. Why?**
The opening line on stdin was something other than the `initialize` control request. Let stdin pass through the wrapper unchanged. The value exists on Claude Code v2.1.317 or later.

**What triggers `initialize_fields_not_delivered`?**
Claude Code couldn't use settings the SDK sent over stdin. One example is `settingsDelivery` set to `'initialize'` together with `--settings` in `extraArgs`. It requires Agent SDK v0.3.345 or later.

**My resume failed. Is the conversation missing?**
Check the value. `resume_target_not_found` (Agent SDK v0.3.334 or later) says there was no conversation to load for the session ID. `session_held_by_background` says the conversation you asked to resume or continue is running as a background session.

**Which values point at directories?**
`cwd_unavailable` covers a working directory that was deleted, moved, or can't be read. `temp_dir_unusable` covers a per-user temporary directory that's unsafe or couldn't be created.

**What does `shell_tool_missing` mean on Windows?**
No shell tool is available. Git Bash isn't there, and PowerShell is absent too or has been turned off with `CLAUDE_CODE_USE_POWERSHELL_TOOL`.

**How do I read `proxy_invalid` and `cli_version_too_old`?**
The first means a proxy setting falls short of a complete URL. The second means this Claude Code version is older than the minimum Anthropic requires.